**Design note: what tmux configuration can and cannot restore for Claude Code**

Running Claude Code inside tmux changes two defaults: Shift+Enter submits the message instead of adding a newline, and desktop notifications never arrive at the outer terminal. Four lines in `~/.tmux.conf`, loaded into the running server with `tmux source-file ~/.tmux.conf`, address these:

```bash
set -g allow-passthrough on
set -g focus-events on
set -s extended-keys on
set -as terminal-features 'xterm*:extkeys'
```

Each feature draws on different lines. Shift+Enter as a newline uses the third and fourth. A Claude Code mod's `Image` uses the first and second, plus the other requirements for drawing inside tmux. Both features take effect after you detach from tmux, attach again, and restart Claude Code. The first line, available in tmux 3.3 and later, is also what to check when desktop notifications fail to appear inside tmux; the other check is whether the terminal application has notification permission in the OS settings.

One feature stays out of reach of `allow-passthrough`. A terminal that implements the OSC 7501 Program Status Protocol can show whether a Claude Code session (v2.1.295 or later) is working, waiting on you, or done. Inside tmux, however, Claude Code checks tmux for support instead of the outer terminal, and passthrough has no influence on that check. A session whose status you want to see in the terminal should be started outside tmux.

The tab title differs once a terminal reports support for the protocol. Claude Code drops the status glyph that it places in front of the title in other terminals, because the terminal displays the session's state itself.